`/legal-builder-hub:disable [skill]` and `/legal-builder-hub:uninstall [skill]` are two commands in the Legal Builder Hub plugin from Anthropic's `claude-for-legal` repository. The first quiets an installed community skill while leaving its files in place, so it can be re-enabled later. The second removes the skill entirely. Both act only on community skills installed through the hub and refuse to touch first-party plugin skills. The detailed uninstall, disable and re-enable workflows behind them are kept in the `skill-manager` reference skill.